Filtering web search results with code might seem to require a second tool and a second charge. In the Claude API it requires neither. When dynamic filtering runs, the API sets up code execution for the request by itself, and those calls add nothing beyond the standard token costs. The setting behind this is the web search tool's `allowed_callers` field, which on `web_search_20260209` and later defaults to `["code_execution_20260120"]`. A complete tool entry can be this short:

```json
{"type": "web_search_20260318", "name": "web_search"}
```